The `fallbacks` parameter, named `Fallbacks` in C# and Go, controls server-side fallback (beta) for Messages API requests that Claude Opus 5.6 refuses. It works on a supported platform together with the `server-side-fallback-2026-07-01` beta header. Its value is either a list of permitted models (`claude-opus-5-5`, `claude-opus-5`, `claude-opus-4-8`) or `"default"`. Under `"default"`, the refusal's category decides which model gets the retry, and a category that has no default model leaves the refusal standing.